**I'm pretty new to this. When people say the browser-use-demo gives Claude a "browser tool", what can Claude actually do with a web page?**

The `browser-use-demo` quickstart in Anthropic's `claude-quickstarts` repository implements a custom browser tool through which Claude interacts with a web browser. Four of its capabilities deal with reading pages, moving between them and filling them in. DOM access lets Claude read a page's structure, with references that identify individual elements. Navigation control lets it browse to URLs and manage the browser's history. Form manipulation lets it set the values of form inputs directly. Text extraction returns all the text content of a page. The same tool also covers element targeting, scrolling, searching within a page and taking screenshots.